The TypeScript example server in the build-mcpb skill (Anthropic's mcp-server-dev plugin) is a standard stdio MCP server. It creates an `McpServer`, registers tools through `server.registerTool` with a name, an object of `description`, `inputSchema` and `annotations`, and a handler, then connects over `StdioServerTransport`. Input schemas use zod, and its read-only tools set `readOnlyHint: true`.

```typescript
import { McpServer } from "@modelcontextprotocol/sdk/server/mcp.js";
import { StdioServerTransport } from "@modelcontextprotocol/sdk/server/stdio.js";
import { z } from "zod";

const server = new McpServer({ name: "local-files", version: "0.1.0" });

const transport = new StdioServerTransport();
await server.connect(transport);
```